# How to page through your organization's external keys with curl

These steps use the Claude API's List External Keys endpoint, `GET /v1/organizations/external_keys`, to collect every external key config in your organization.

**1. Fetch the first page.** Send your API key as a bearer token in the `Authorization` header:

```bash
curl https://api.anthropic.com/v1/organizations/external_keys \
    -H 'anthropic-version: 2026-10-21' \
    -H "Authorization: Bearer $ANTHROPIC_API_KEY"
```

With no query parameters, this call uses a page size of 20. The newest configs arrive first, because the endpoint orders its results by creation time.

**2. Pick a page size if 20 does not suit you.** The optional `limit` query parameter sets the number of results per page. It accepts values from 1 up to 100.

```bash
curl "https://api.anthropic.com/v1/organizations/external_keys?limit=100" \
    -H 'anthropic-version: 2026-10-21' \
    -H "Authorization: Bearer $ANTHROPIC_API_KEY"
```

**3. Read `next_page` in the response.** A string there is an opaque cursor, meaning a token that you hand back as it came. A null there means that no more results remain and you can stop.

**4. Request the following page.** Put the cursor in the optional `page` query parameter. Here `$CURSOR` holds the `next_page` value from the previous response:

```bash
curl "https://api.anthropic.com/v1/organizations/external_keys?limit=100&page=$CURSOR" \
    -H 'anthropic-version: 2026-10-21' \
    -H "Authorization: Bearer $ANTHROPIC_API_KEY"
```

**5. Repeat steps 3 and 4** until `next_page` is null. Since the order runs from newest to oldest, each later page holds older configs, and the final page contains the oldest one. If you only want the most recently created config, a single request with `limit=1` is enough.